**A colleague can open a document fine in Microsoft 365, but Claude won't read it, and some emails are missing when Claude lists a folder. Is the connector broken?**

On an Enterprise plan, this may be sensitivity label blocking. Owners and Primary Owners can choose Microsoft Purview sensitivity labels to block. Claude's Microsoft 365 connector then refuses content that carries a blocked label, and also content whose label it can't determine, such as a password-protected file. Mail folder lists leave these emails out. Members can still open the same content in Microsoft 365, which matches what your colleague sees.

An Owner or Primary Owner can check which labels are blocked in **Organization settings > Data and privacy** under **Blocked sensitivity labels**.